**We're building on the Claude API. Which route gets us FedRAMP High? Does Claude Platform on AWS count, since it's on AWS?**

Claude Platform on AWS does not count. Anthropic's Claude for government page says the Claude API from Anthropic, including Claude Platform on AWS (the Claude API with AWS billing), is not FedRAMP authorized today. Two routes offer the Claude API at FedRAMP High: Amazon Bedrock in AWS GovCloud, and Google Vertex with Assured Workloads. Anthropic's guidance is to use Bedrock or Vertex whenever you need a FedRAMP environment. Being sold through AWS Marketplace doesn't change a product's authorization, so Claude Platform on AWS remains unauthorized even when bought there.